**Q: I'm a paralegal getting a disclosure ready for Anthropic's ip-legal invention-intake skill, and I'd love to know what counts in an invention's favor on obviousness. What does it look for?**

The obviousness screen in `/ip-legal:invention-intake`, from the claude-for-legal repository, lists three green flags (✓). Teaching away means the prior art expected the opposite result or said the approach wouldn't work. An unexpected result means the combination produces something that a person of ordinary skill in the art (POSA) would not have predicted. Long-felt need means the problem was known and attempts to solve it had failed. Even with these present, the skill tells Claude never to conclude non-obviousness, since this step is a screen and not a § 103 analysis.